`@zoom/rtms` is the SDK that the zoom-rtms skill, in the partner-built Zoom plugin of anthropics/knowledge-work-plugins, recommends for connecting to Zoom Realtime Media Streams (RTMS). It suits most use cases and has low complexity because it handles the WebSocket work. The skill's other approach is a manual WebSocket implementation, which fits custom protocols and other languages but is rated high in complexity, since the developer implements the full two-phase protocol.